A homework-help app's developer requests a month of daily Claude usage and receives only seven days. Nothing is broken: `/v1/organizations/usage_report/messages`, in the legacy Usage and Cost API for Claude Console organizations, limits the number of time buckets (fixed aggregation intervals) according to `bucket_width`.

| `bucket_width` | Default buckets | Maximum buckets |
| --- | --- | --- |
| `1m` | 60 | 1,440 |
| `1h` | 24 | 168 |
| `1d` | 7 | 31 |

Seven is the default for `1d`, and 31 is its ceiling. Hourly reports run from a default of one day to a maximum of one week, and minute reports from one hour to one day. To collect remaining data, the developer paginates: while `has_more` is `true`, he passes the response's `next_page` value as `page` in the next request.